**The `## Verifying your work` block in CLAUDE.md**

The verification block is a part of CLAUDE.md, the file of instructions for Claude, that lists the checks to run and what passing means for each. Claude Academy's AI-native SDLC playbook gives this example, covering build, test, and lint:

```markdown
## Verifying your work

- Build: make build (must finish with "Build succeeded")
- Test: make test (all green; never skip or delete a failing test)
- Lint: make lint (zero warnings)

Run all three before reporting any task complete, and paste the output.
If a test fails, fix the code, not the test.
```